**Cheaper-build ideas stay off the customer quote**

A suggestion to switch from 2.5 in round bar to rectangular bar, which would remove most of the profile roughing in one operation, is meant for the estimator's eyes. Rephrasing does not make it acceptable for the customer, since no wording of such an idea may enter the quote. The claude-for-manufacturing plugin's geometry estimate contract collects these suggestions in `cost_down_proposals` and confines them to the internal sheet that `quote-build` produces.